**I assumed personas need a page of backstory to have any effect, so I left my system prompt empty. Mistake?**

You can get an effect with far less than a page. Giving Claude a role in the system prompt focuses both its behavior and its tone on your use case, and a single sentence already makes a difference. For a programming helper, this is a working role:

```text
You are a helpful coding assistant specializing in Python.
```

It names the job (coding assistant) and the specialty (Python), and that is all it needs in order to count as a role prompt. The technique holds for current Claude models, including Claude 4.6 and later and Claude Haiku 4.5. Write one line describing who Claude should be in your application and place it in the system prompt.